**Decision guide: can this agent move to Claude Managed Agents?**

A good candidate is a program that calls `POST /v1/messages` in a loop, executes tool calls itself and appends results to the history. Claude Managed Agents can replace most of that loop. Check these points before committing.

**Is beta acceptable?** Managed Agents is in beta, under the header `managed-agents-2026-04-01`.

**Which platform do you use?** The beta is offered on the Claude API, Amazon Bedrock, Claude Platform on AWS, and Claude Models on Google Cloud (Anthropic managed). Amazon Bedrock differs enough that parts of the general migration guidance don't apply as written, so read the Bedrock-specific Managed Agents guidance first.

**What is the retention position?** Managed Agents is not eligible for Zero Data Retention (ZDR). The one exception is self-hosted Managed Agents under Legacy ZDR. Sessions are stateful, and a transcript persists until you delete it.

**Is your model supported?** The supported model IDs, by family, are:

- Fable: `claude-fable-5-2`, `claude-fable-5-1`, `claude-fable-5`
- Mythos: `claude-mythos-5-2`, `claude-mythos-5-1`, `claude-mythos-5`, `claude-mythos-preview`
- Opus: `claude-opus-5-6`, `claude-opus-5-5`, `claude-opus-5`, `claude-opus-4-8`, `claude-opus-4-7`, `claude-opus-4-6`, `claude-opus-4-5-20251101`
- Sonnet: `claude-sonnet-5-6`, `claude-sonnet-5-5`, `claude-sonnet-5`, `claude-sonnet-4-6`
- Haiku: `claude-haiku-5-5`, `claude-haiku-4-5-20251001`

**Do you depend on particular web tool fields?** The `web_search` and `web_fetch` tools in Managed Agents lack three fields that the Messages API offers: `max_uses`, `citations` and `cache_control`. An agent that relies on any of them will not be able to set it after the move.